**Two seconds or twenty?**

People using a Claude-powered app in production wait a number of seconds, and the owner pays a dollar amount per call. A relative figure describes neither directly: the same percentage improvement could apply to a 2 s turn or a 20 s turn. An eval report should open with something like "19.8 s/turn, $0.031/call, 480 output tokens" and only afterwards add a comparison such as "33% faster than baseline". That ordering is the reporting rule for side-channel metrics, the non-quality measurements of an eval.